**Save does not take effect instantly**

Clicking **Save** on a Linked billing OAuth app in the Claude Console records the change, but it can take a few minutes to reach `auth.claude.com`, Anthropic's authorization server. After your last edit, for example selecting the operator service account or the default workspace, wait a few minutes before you link a customer. Linked billing is a beta feature of Claude Platform.